Leila is measuring retrieval quality by running the same few hundred test questions again and again with different settings. Each pass converts identical questions into vectors afresh, which slows every round.

The Python `VectorDB` class in the Claude Cookbook's Contextual Retrieval guide (September 2024) keeps a `query_cache` for this purpose. It is a dictionary that maps each query string to its embedding, and it speeds up repeated searches during evaluation:

```python
if query in self.query_cache:
    query_embedding = self.query_cache[query]
else:
    query_embedding = self.client.embed([query], model="voyage-2").embeddings[0]
    self.query_cache[query] = query_embedding
```

A question seen before skips the Voyage AI call. The cache can also be written to disk: `save_db` serializes it as JSON and pickles it together with the embeddings and metadata.

```python
data = {
    "embeddings": self.embeddings,
    "metadata": self.metadata,
    "query_cache": json.dumps(self.query_cache),
}
```

When Leila reopens the database, `load_db` restores the saved cache with `json.loads`.